When a billing question needs background on an account, Claude can find the customer, find that customer's aliases, and pull account details for context. Three tools relate to this work: `listCustomers`, `listCustomerAliases` and `getCustomer`. All three belong to the Sequence connector, the Claude marketplace integration that lets Claude work with billing and revenue data in Sequence.